**Startup check fails even though NetworkPolicy is on**

*We've run Kubernetes for years and our network plugin supports NetworkPolicy. Still, self-hosted Claude Managed Agents sandboxes log `refusing to start: this pod can still reach` and an address. Where should I look?*

Two common causes fit. The first is enforcement: the plugin has to enforce policies for the IP version of the logged address, and that includes IPv6. If the address is IPv6, such as `2606:4700:4700::1111`, confirm that the plugin enforces policies for IPv6 traffic.

The second is a rule you wrote yourself. One of your network policies or host firewall rules may open that address to the sandbox. Find the rule and exclude the sandboxes from it. Their pods are labeled `anthropic.com/role: sandbox`.